When an analysis finishes in Claude Science and no automatic check begins, there are two fallbacks: asking Claude to check its work, or selecting **Review** in the chat's activity panel. The location of the chat may explain the missing check. Cowork and scheduled tasks don't run auto-review, and certain chats lack support for it. Auto-review is available on a computer, through claude.ai or the Claude desktop app.